To learn what a person thought of each test run of a draft skill, Claude needs their comments tied to specific runs. Each comment is stored as an entry in a `reviews` array: `run_id` identifies the run, `feedback` holds the comment text, and `timestamp` is the third field. Outside the array, `status` takes a value such as `"complete"`. One entry looks like this:

```json
{"run_id": "eval-0-with_skill", "feedback": "the chart is missing axis labels", "timestamp": "..."}
```

Anthropic's skill-creator skill (claude-plugins-official repository) keeps these entries in `feedback.json` and has Claude open that file after the user reports being done.